The case-brief skill in the law-student plugin of anthropics/claude-for-legal falls back on a default Markdown template when no format preference has been captured for the student. The template is headed by the case name and cite, and begins like this:

```markdown
## [Case Name], [cite]

**Court:** [court, year]
```

Facts, Procedural posture, Issue, Holding, Reasoning, Rule and Notes follow. Notes covers a dissent worth knowing, whether the case is distinguishable on its facts, and how the professor emphasized it.